**`workspaces.type` set to `all` and the workspace list**

`workspaces.type` is a field of a telemetry destination in the Claude API. When its value is `all`, the destination doesn't have a workspace list. Calling List Telemetry Destination Workspaces (`GET /v1/organizations/telemetry_destinations/{destination_id}/workspaces`) for such a destination therefore returns an empty page. The endpoint reports the entries on a destination's list, and an `all` destination has no list to report from.